The weekly summaries from a support team's scheduled Claude agent read differently than they did last month. Luis, who leads the team's tooling, wants to know which revision of the agent was behind each run, and his chat-message notes about changes are incomplete.

List Deployment Runs on the Claude API (`GET /v1/deployment_runs`, Managed Agents beta, header `anthropic-beta: managed-agents-2026-04-01`) answers this. Each deployment run, the record of one firing of a deployment, has an `agent` field holding an `id`, `"type": "agent"` and a numeric `version`:

```json
{
  "id": "agent_011CZkYqphY8vELVzwCUpqiQ",
  "type": "agent",
  "version": 1
}
```

The field is a snapshot of the agent at fire time and is always fully resolved, because deployments pin an agent and a version. Luis filters by `deployment_id` and compares `agent.version` across runs against their `created_at` times.